# Worked example: adding `commit-commands` to Claude Code

Priya wants Claude Code to have commands for committing, pushing, and opening pull requests. The `commit-commands` plugin in Anthropic's official marketplace, `claude-plugins-official`, provides them.

**On her laptop, in the terminal.** She runs `claude` in her project. Her version is v2.1.339 or later, which the direct install requires, and she wants the plugin in every project on this machine, so she types the plugin and marketplace names together:

```text
/plugin install commit-commands@claude-plugins-official
```

Claude Code installs it at user scope with no confirmation step. Had she picked the plugin from the command's suggestion list, the result would have been identical.

**Checking the result.** She types `/` and finds `/commit-commands:commit`, which follows the `/<plugin>:<skill>` pattern that plugin skills use. For a second check she opens `/plugin`, where the **Installed** tab lists the plugin along with its scope. From her shell she runs:

```text
claude plugin list
```

The output is the same list, with `Version`, `Scope`, and `Status` lines.

**A teammate using the desktop app.** Marco works in a local session in the Claude desktop app's **Code** tab, and the same steps would apply in an SSH session. He clicks **+** beside the prompt box and sees **Plugins** where **Add plugins** might have been, so he selects **Plugins** and then **Browse plugins**. If **Browse plugins** had been missing, **Manage plugins** would have been the entry to choose. He selects `commit-commands` and is offered three scopes: his user account, this project, or local-only. He chooses local-only to try it in one repository.